**Am I right that the PopHIVE plugin has wastewater data as well as the usual CDC reporting?**

That's correct. Wastewater monitoring is one of the data types in the PopHIVE Public Health Data plugin, which is listed in the Claude marketplace. It sits beside respiratory disease surveillance taken from multiple CDC systems, so the CDC material on respiratory illness is not limited to a single feed. Two further types appear in the same part of the listing: Google Health Trends and chronic disease prevalence data. Childhood immunization data from CDC NIS and Epic Cosmos is included too.